**Can Claude's code execution sandbox work with Excel, Word, PowerPoint and PDF files, or is it only set up for number crunching?**

It goes beyond numerical work. The container used by the Claude API's code execution tool has these file processing libraries pre-installed: openpyxl, xlsxwriter, pillow, pypdf, pdfplumber, python-docx and python-pptx. Between them they address spreadsheets (openpyxl, xlsxwriter), images (pillow), PDFs (pypdf, pdfplumber), Word documents (python-docx) and PowerPoint decks (python-pptx).

A group of utilities is pre-installed as well: tqdm, python-dateutil, pytz and sqlite3. Since the container has no internet access and nothing further can be installed at runtime, check the pre-installed libraries first when your workflow depends on a particular file format.